**Quick versus full setup in the commercial-legal plugin**

Anthropic's `commercial-legal` plugin, part of the claude-for-legal repository, is meant for people who review, negotiate and manage commercial contracts: vendor agreements, SaaS MSAs (master services agreements), NDAs and renewals. Its cold-start interview opens with a short preamble that sends users in other practice areas to `/legal-builder-hub:related-skills-surfacer` and asks "Quick or full?" The skill directs Claude to wait for that pick before showing anything else.

| | Quick setup | Full setup |
|---|---|---|
| Stated time | 2 minutes | 15 minutes |
| Basics | Role, practice setting, jurisdiction, playbook side (sales or purchasing) | The same basics, with the items below added |
| Playbook positions | Working defaults, including LoL (limitation of liability) cap and indemnity direction | The team's real positions on LoL, indemnity, DPA (data processing agreement), term and governing law, calibrated to its side |
| Escalation | Default thresholds | Full matrix with dollar thresholds and automatic escalations |
| House style | Default | The team's own, plus the renewal-alerts destination |
| Further additions | None | The one-thing deal-breaker, and positions extracted from signed agreements |

On the quick path, the questions are limited to Part 0 (role, practice setting, integrations) and the playbook side. Everything else is written into the config with `[DEFAULT]` markers. The closing message tells the user that when a skill's output feels off, the cause is usually a default that needs tuning.

Choosing quick does not lock a team in. The first command below runs the entire interview at any time, and the second repeats one part:

```
/commercial-legal:cold-start-interview --full
/commercial-legal:cold-start-interview --redo <section>
```